# An annotated launcher script and its contract with the poller

The `--on-work` flag splits a self-hosted Claude Managed Agents worker (beta on the Claude API and Claude Platform on AWS) into two parts. The `ant` CLI poller claims work items, and your script decides what happens to each one.

```bash
ant beta:worker poll --on-work ./launch.sh --log-format json
```

`--log-format json` selects output for structured log ingestion in place of the default `text`.

```bash
#!/bin/bash
# launch.sh: called once per claimed work item
work_item="$(cat)"                                    # (1)
echo "work=$ANTHROPIC_WORK_ID session=$ANTHROPIC_SESSION_ID" >&2   # (2)

# (3) Forward the work item's secret as ANTHROPIC_WORK_SECRET here.

ant beta:worker run \
  --max-idle 90s \
  --max-concurrent-calls 2 \
  --log-format json                                   # (4)
```

1. Standard input carries the work item as JSON. Once `--on-work` is set, the poller calls the script and does not run tools in process.
2. Session details come through the environment. The poller sets `ANTHROPIC_WORK_ID` for the claimed item and `ANTHROPIC_SESSION_ID` for the session it represents. It also passes along `ANTHROPIC_ENVIRONMENT_ID` and `ANTHROPIC_ENVIRONMENT_KEY`.
3. This placeholder marks a step that belongs to you. `ANTHROPIC_WORK_SECRET` is the work item's secret for its session, and the poller leaves it unset.
4. `ant beta:worker run` handles the one claimed session and exits. The idle limit and the cap on simultaneous tool calls are given here because a poller with an `--on-work` script ignores `--max-idle` and `--max-concurrent-calls`. On the `poll` line above, they would have no effect.